# Decision guide: which built-in context should an Agent SDK agent turn off?

Claude Code adds context of its own to Claude Agent SDK sessions. The test for removing a piece is whether your agent supplies its own version of the same guidance. If it does, leaving the built-in piece on can produce conflicting instructions. A prompt may require commit messages like `PROJ-142: fix login redirect` with no trailers, yet Claude Code still tells Claude to finish each message with a `Co-Authored-By` trailer.

**Do you have your own commit or pull request attribution?**
Set `attribution.commit` and `attribution.pr` to your wording. If you want no trailer and no pull request footer at all, set both to empty strings.

**Should one settings source stay out of the session?**
Leave `'user'` or `'project'` out of the `settingSources` option. The whole source is dropped, including its CLAUDE.md.

**Should no CLAUDE.md file reach Claude?**
Set `CLAUDE_CODE_DISABLE_CLAUDE_MDS=1`, which covers every CLAUDE.md file.

**Do you want task list nudges, file-changed notes and the skill list gone?**
Set `CLAUDE_CODE_DISABLE_ATTACHMENTS=1`. It has a side effect: `@` file mentions are sent as plain text and are no longer expanded into file content. It does not stop background task notifications or the list of available subagents.

**Is `@` mention expansion the only thing to stop?**
On Claude Code v2.1.299 or later, choose the narrower `CLAUDE_CODE_DISABLE_FILE_MENTIONS=1`. Claude is given the paths and a note to read them with its file tools, so each read shows up to `PreToolUse` hooks as a tool call.